**Glossary for reading Claude Tag API lists**

These terms determine what appears, and what doesn't, when an administrator audits Slack settings with the Claude Tag API. The API is in beta and available to Claude Enterprise organizations only.

**Bundle.** A named set of access, such as connectors and repositories. A Bundle can be attached to a channel, a workspace or something else, for example the Slack defaults or a rule that covers many channels.

**Slack defaults.** The organization-wide values set in claude.ai, one of the three levels a channel's settings can come from, along with the workspace and the channel itself.

**Target.** A Bundle's attachment to a channel (`slack_channel`) or a workspace (`slack_workspace`). Targets are a subset of attachments. Any other attachment is outside the target list and has to be found in claude.ai.

**Managed Bundle.** A Bundle that Claude Tag manages, such as one it creates for a channel. The API leaves these out.

**Channel that isn't set up.** A channel that List Slack Channels doesn't return. Having no stored settings, it follows its workspace. An auditor who knows of such a channel reads the workspace with `include_inherited` set to `true` to learn what applies there.

**Grid workspace that isn't set up.** A workspace in a Slack Enterprise Grid that the API doesn't list. Check claude.ai for these.

**How the last three entries relate.** They are the three kinds of object that the API's lists skip: one kind of Bundle, one kind of channel and one kind of workspace. Reading every page of every list is required for an audit, yet it doesn't surface any of them. For an unlisted channel, the API still offers an indirect answer through the workspace's settings.